A `pause_turn` continuation request, the follow-up sent after the Claude API pauses its server-side tool loop, has to include the same tools as the request that was paused. The paused turn may end on a `server_tool_use` block for a tool that has not run yet. If the continuation leaves that tool out, the API returns a validation error.